**Background reading on Zoom OAuth concepts**

Five topics make up the conceptual groundwork that the partner-built Zoom plugin provides for Zoom authentication: which of four flows to use (S2S, User, Device or Chatbot), how tokens expire, get refreshed and get revoked, how PKCE secures public clients such as mobile apps and single-page apps, how Classic scopes differ from Granular ones, and how `state` provides CSRF protection. Each topic has its own file, and together they form the `concepts/` folder of the plugin's `zoom-oauth` skill in Anthropic's knowledge-work-plugins repository.